The user's checkout stays unedited while Claude works on reducing a codebase's default attack surface, yet the user still receives more than advice. Every reachability gate is written up as a concrete patch file and placed in the stage's own `gates/` directory. This is how delivery works in the Claude Security plugin's attack-surface-analysis skill at Stage 1, Default Attack Surface Reduction.